**A revoked key, a forbidden action or a wrong model ID in C#**

Revoking an API key leads to a 401 from the Claude API, which the Anthropic C# SDK raises as `AnthropicUnauthorizedException`. A credential that is not allowed to perform the request gets a 403, raised as `AnthropicForbiddenException`. A typo in the model ID yields a 404 and `AnthropicNotFoundException`. The remaining client errors follow the same pattern: malformed requests (400) become `AnthropicBadRequestException`, status 422 becomes `AnthropicUnprocessableEntityException`, and too many requests (429) become `AnthropicRateLimitException`. Every one of them is also an `Anthropic4xxException` by inheritance.